A Slack thread with Claude Tag can move to a different model in mid-conversation, right when someone posts the next message, and the reply footer, which always names the model that handled the reply, shows the difference. Threads where a person had already asked Claude to switch models are the exception. Fresh sessions begin on the updated model from the start. All of this follows from a change to the **Model** setting for that channel, workspace, or organization.